Rakuten's "AI journey," a phrase that Rakuten manager Manoj Desai used for the effort that includes Anthropic's coding tool Claude Code, is described in Anthropic's case study in terms of its basis and its aim. The basis is a set of values that Rakuten and Anthropic share around developing helpful, honest and harmless AI. The aim is to responsibly transform how software is created and delivered to customers. Both descriptions are the case study's own.